**New to the Claude API here. What does "temperature" actually do?**

Temperature is a parameter that sets how random a language model's predictions are while it generates text. One way for a model to write is to keep selecting whichever prediction is most likely. By adjusting temperature, you can encourage it to go beyond those top predictions and try words and sequences that are rare, uncommon, or surprising. Raising the value leads to more diverse output, and lowering it keeps the text nearer to the most probable wording. Temperature is a general language model concept and is not specific to Claude.